**Linux and Windows compared for `claude-security --tui`**

The `claude-security` command of the Claude Security plugin supports two platforms, Linux and Windows. It does not run on macOS, and WSL 2 is unsupported. On both platforms, the full-screen view needs Node.js 18 or newer on the `PATH`, with 22.13 or newer preferred for its more complete permission model.

| Point | Linux | Windows |
| --- | --- | --- |
| Start command | `claude-security --tui --provider <provider>` | `claude-security --tui --no-sandbox` |
| Note on flags | Add `--sudo` on Ubuntu 24.04 and newer | `--no-sandbox` replaces `--provider` |
| `Shift+Tab` (previous panel) | Works | Not available |
| `Ctrl+Z` (go to the shell) | Works; the scan can pause until you type `fg` | Not available |

The provider is `anthropic`, `bedrock`, `vertex` or `foundry`. After the command starts, `y` accepts the time and token cost and `n` cancels. The `--changes` flag restricts the scan to the branch's changes.

Windows carries a warning in the plugin's TUI.md: the scan runs with no sandbox, its agents execute commands with the user's access, and the trust model in SECURITY.md should be read first.

The other keys have no platform limit. The arrow keys or `k` and `j` choose a finding or scroll, and `Enter` opens the chosen finding after the scan ends. `Tab` moves to the next panel, `l` shows the narration (a log of what the scan does), `m` shows only the map, `?` shows the keys and the map legend, and `Ctrl+L` draws the screen again.